**So after I ask a Claude Managed Agents agent to open a GitHub PR, it's fire-and-forget, right? I just wait for the result?**

It doesn't have to be. Claude Managed Agents (beta) has a session event stream, and it serves two purposes during pull request work. You can stream the session's events while the agent is busy, and you can steer the agent while it opens the pull request. The GitHub side comes from a repository mounted in the session sandbox plus the GitHub MCP server, which lets the agent create branches, commit changes and push them. If you want to follow or redirect that work as it happens, the session event stream is the feature to use.